**Q: I hit the web search limit in Claude Code, ran `/clear`, and searches still do nothing. Wasn't that supposed to reset things?**

Normally it does. Running `/clear` at the Claude Code prompt starts a new conversation and resets the count of WebSearch calls, which is limited to 200 in an interactive terminal session.

There is one exception, and it may be what you're seeing. If work that can still spawn subagents survives the clear, the count carries over instead of resetting. A running workflow is an example of such work. In that situation, your other options are to raise the cap with `CLAUDE_CODE_MAX_WEB_SEARCHES_PER_SESSION` or, on Claude Code v2.1.290 or later, to wait for the limit to refill.